**Myrealtrip and AICX at Code with Claude: the refund fee case study**

The session by Myrealtrip and AICX at Code with Claude was built around airline refund fee calculation. According to its description on claude.com, the two were to use that calculation as a case study and share how they solved three problems: latency, consistency and testability. Those problems had surfaced when an LLM (large language model) was asked to handle the math of the refund fees.